A small theater-ticket upsell bot changed hands, and the new maintainer inherits an Amazon S3 bucket whose IAM roles for Anthropic were created by the previous owner's custom deployment tool. Those roles have since been wiped. The handover folder contains one file saved from the **Connect storage** dialog.

That file is the blueprint. For customer-owned storage in Enterprise Frontier Safeguards (EFS), which is in beta, roles built with your own tooling are restored by creating them again with the same names, using the trust policies and permissions in the **Connect storage** file. The aim is roles exactly as they were before.

Had the previous owner not kept the file, the maintainer's next step would be to contact the Anthropic account team. Buckets deployed through Terraform or CloudFormation follow different restore paths.